Code Mode, the experimental Claude Code feature in which Claude writes JavaScript that calls tools, gained cloud provider support after its launch. In a December 10 update to its November 12, 2026 changelog entry, Anthropic announced that the mode also works through cloud providers such as Amazon Bedrock, Google Cloud's Agent Platform, and Microsoft Foundry. This route needs Claude Code version 2.1.331 or later, and the update points readers to the requirements for more details.